A developer who repeats the credential search after migrating and still finds a key owned by the organization that runs the session has not skipped a step. That result is expected from the procedure for moving Claude API calls out of `limited` cloud sandboxes in Claude Managed Agents, a beta feature. Its removal step covers only other organizations' API keys. Keys from the session's own organization remain, and so do keys from trusted organizations, those whose credentials an admin has allowed to work in the sandboxes.